A comic-book price guide has an agent that checks auction listings, and its developer wants a checklist of how links can legitimately reach it.

In Claude Managed Agents (beta), the `web_fetch` tool opens only URLs that have already appeared in the session. Five sources count:

- the text of a user message, including end-user text you relay
- the description of a `user.define_outcome` event
- the address of a web search result
- the text of a page `web_fetch` returned earlier, if it is not a PDF and shows the full URL
- the text of a custom tool's result from a direct call, unless it is marked `is_error: true`

So a collector's pasted link works, as does one returned by the guide's own listings tool. The `https://` prefix is optional: `example.com/docs` can count. A link displayed as words, like "Contact support," cannot always be opened.